**Q: I assumed the vendor-ai-review skill ships with its own built-in view of what a good AI contract looks like and grades vendors against that. Is that how it works?**

No. In the vendor-ai-review skill, from the ai-governance-legal plugin of Anthropic's claude-for-legal repository, the default positions come from your team's playbook, not from the skill. For each core term, it tells Claude to extract what the vendor's contract actually says and compare that with your team's recorded position. A position has three levels: standard, acceptable fallback and automatic no. These are kept under the `## Vendor AI governance` heading of this file:

```
~/.claude/plugins/config/claude-for-legal/ai-governance-legal/CLAUDE.md
```

The skill supplies the list of terms and what to look for in each one, while your team supplies the yardstick.